"Model deprecations, lifecycle states, and support" is the MongoDB documentation page that gives each Voyage AI model's lifecycle status and recommended replacement. It is useful alongside the known successions. Among text embedding models, `voyage-4-large` follows `voyage-3-large`, `voyage-4` follows `voyage-3.5`, `voyage-4-lite` follows `voyage-3.5-lite`, and `voyage-code-4` follows `voyage-code-3`. Among rerankers, `rerank-3` follows `rerank-2.5`, and `rerank-3-lite` follows `rerank-2.5-lite`.